**Claude Tag remembered something incorrect in our Slack channel. Do I need an admin to fix it?**

Not for that. Any person in the channel can ask Claude Tag, the Claude app for Slack, what it remembers there, and can tell it to correct a note or delete it. An Owner of the Claude organization has direct access as well and can view, edit, and delete notes for a workspace or a channel. The Owner goes to **Claude's access > Channels**, opens the workspace's page, and picks **View memory files** from the **⋯** menu. A channel's page works the same way when that channel has memory of its own. The same files are also reachable from the **Memory** tab on the **Activity** page.